The QuickBooks report traps file in Anthropic's Small Business plugin equates two mistakes. One is reporting a 100% gross margin, which the QuickBooks profit-and-loss summary can produce by showing expenses as zero. The other is building a margin analysis, a price recommendation or a board-facing "top products" section on a small share of revenue, 4% in its example, while implying that it describes the whole company. The file calls the second "the same error as a 100% gross margin, arriving by a different door."